Writing a list of `(text, level)` items, here called `content`, into a slide's body placeholder with python-pptx takes three moves once the shape has been matched by its `placeholder_format.idx`. The existing paragraphs are emptied with `para.clear()`, the first item is written into the first paragraph, and the rest are appended:

```python
tf = shape.text_frame
for para in tf.paragraphs:
    para.clear()
tf.paragraphs[0].text = content[0][0]
tf.paragraphs[0].level = content[0][1]
for text, level in content[1:]:
    p = tf.add_paragraph()
    p.text = text
    p.level = level
```

Anthropic's ppt-template-creator skill, found in the financial-analysis plugin of anthropics/financial-services, embeds this sequence in the skills it creates.